A customer success manager has a meeting tomorrow with an account that she recently inherited. She needs an organized write-up, and she particularly wants to know how her company's partners connect to this customer and what they have been doing lately.

The `ecosystem-informed-account-brief` skill is built for this request. It is one of six skills in Crossbeam Skills, a plugin in the Claude marketplace for partnership and go-to-market teams. According to the listing, the skill produces a structured account brief enriched with Crossbeam's ecosystem intelligence and signals. Three kinds of enrichment are named: partner overlap, ecosystem relationships and recent partner activity signals. Overlap and relationships speak to her question about how partners connect to the account, and the activity signals speak to what has happened recently.